Marta's terminal can draw kitty graphics protocol images with Unicode placeholders. Even so, a Claude Code mod she uses for viewing architecture diagrams shows her only dimmed text, the `alt` text of the mod's `Image` element.

For users in her position, Claude Code provides the environment variable `CLAUDE_CODE_FORCE_TERMINAL_IMAGES`. Someone who sees the dimmed text in a terminal that draws such images can set it to `1`.

The variable shouldn't be set in four situations:

* inside GNU screen
* inside tmux older than 3.3
* in a tmux popup
* with tmux's `allow-passthrough` option off

In those cases the user sees no picture, and a box appears in place of the `alt` text, so even the description is lost. Marta runs Claude Code directly in her terminal, outside screen and tmux, so none of the four applies to her.